**Q: My understanding is that the S&P Global equity research tear sheet always says whether the company beat or missed Street expectations. Is that so?**

A: Not always. Consensus is what analysts collectively expected, and the tear-sheet skill in the S&P Global plugin (anthropics/financial-services) frames the headline earnings bullet as a beat or miss only when consensus estimate data is available for the reported period. In that case the wording follows the pattern "Revenue of $X beat/missed consensus of $Y by Z%." If the tools do not provide consensus data for that period, the skill instructs Claude to describe results in absolute terms and growth rates only, and not to fabricate consensus figures.